**I'm new to this and trying to make sense of the DeepL plugin for Claude. Which of its tools deal with plain text, and which deal with files like a full document?**

There are three of each. For text, the DeepL plugin in the Claude marketplace has `translate-text`, `rephrase-text`, and `correct-text`, which match the translating, rephrasing, and correcting functions that its listing describes. For documents, it has `upload-document`, `get-document-status`, and `download-document`. The listing says the plugin translates entire documents as well as text, across 100+ languages and from chat. Those six tools are part of a set of 14, and the other eight concern glossaries, style rules, custom instructions, and languages.